**What is `index` on content block events?**

*Parsing a Claude stream with text and a tool call. How do I know which delta belongs to which part of the response?*

Use `index`. In a Claude Messages API stream, each content block (one item of the response, such as text or a `tool_use` call) has an `index` equal to its position in the final Message `content` array. A delta with `"index": 1` updates the block that ends up at `content[1]`.

Every block has the same life cycle: a `content_block_start` event, any number of `content_block_delta` events, and a `content_block_stop` event. A simple approach is to create an entry for that index on start, apply each delta to the entry with the matching index, and finish the entry on stop.